A dedicated service account with nothing beyond the required Agent Platform roles is one thing a team must have before its GitLab jobs can run Claude Code on Google Cloud. The other is a Google Cloud project in which Workload Identity Federation trusts GitLab OIDC and Google Cloud's Agent Platform API has been turned on. These are prerequisites for using Google Cloud's Agent Platform as the provider for Claude Code GitLab CI/CD, a beta integration.